How do you choose the directory where a repository shows up in a Claude Managed Agents (beta) session? The path is a value you write in the session resource that describes the repository. If the code at `https://github.com/org/frontend` should be mounted at `/workspace/frontend`, the PHP resource array of type `github_repository` states that path under `mount_path`. This array then goes in the `resources` list given to `$client->beta->sessions->create`.

```php
$frontend = [
    'type' => 'github_repository',
    'url' => 'https://github.com/org/frontend',
    'mount_path' => '/workspace/frontend', // where the repository is mounted
    'authorization_token' => 'ghp_your_github_token',
];
```